An engineer supporting a health plan's legal team has narrowed the choice to two strong models and wants numbers. The README of the contracts skill in Anthropic's Claude for Healthcare plugin lists them as opus and fable. Opus scored 100% on paraphrase recall (finding facts written in disguised wording) and 91% on chain resolution in family mode, where a contract and its amendments are read together. Its 500-document sweep took 389 seconds, and 0.2% of documents needed rescue by reader agents. Fable scored 98% and 93%, took 463 seconds, and also left 0.2% for rescue. Opus leads on recall and speed, fable slightly on chains. All times came from one 18-core laptop at concurrency 32, so the README says the relative shape is the signal, not the absolute seconds.